**Q: My app can't get into a meeting through the Zoom Meeting SDK. What do the different join errors mean?**

The Meeting SDK troubleshooting guide in the partner-built Zoom plugin for Claude lists four join errors, each with a possible cause and a fix.

- **"Invalid signature"**: the JWT (the signed token your app presents) may be malformed or expired. Regenerate the signature server-side.
- **"Meeting not found"**: the meeting number may be invalid. Verify that the meeting exists.
- **"Wrong password"**: the password may not match. Check the meeting password.
- **"Meeting locked"**: the host may have locked the meeting. Contact the host.

The guide labels these as possible causes, so treat each one as the first thing to check for that message.